Previewing a candidate TRES Finance rollup rule needs no reshaping of the rule, since the preview takes the camelCase form already used by the create mutation. In that form `platform`, `balanceFactor` and `fees` are enum names (for example `OUTFLOW` and `ONLY`), alongside `internalAccountId`, `assetId` and whichever of `methodIds`, `subtxType`, `minAmount`, `maxAmount` and identifiers apply. The object goes unchanged into the variable declared as:

```graphql
$rule: RollupRuleInputType!
```

That variable feeds `subTransactionRollupRulePreview`, and passing it verbatim is what the tres-rollup-review skill in the TRES Finance plugin for Claude Code tells Claude to do.